To have Claude agents review pull requests through GitHub Actions, a repository needs a secret named `ANTHROPIC_API_KEY` holding an Anthropic API key, a workflow at `.github/workflows/review.yml` copied from `ci/review.yml`, and the app's folder placed at `tools/pr-crew/`. That folder should omit `tinyshop/` and `tests/`; if they come along, the repository's pytest run picks up their tests. The folder to copy is `pr-review-crew/` in claude-quickstarts, the pull request review crew.